**When did Claude Code get sandboxing for shell commands? I'm also curious when web sessions could first be moved to my terminal.**

Both arrived in one release, Claude Code 2.0.24, dated October 20, 2025. It released a sandbox mode for the BashTool, the tool Claude Code uses to run shell commands, and the platforms named for it were Linux and Mac. For Claude Code on the web, the release added support for web-to-CLI teleport, meaning a session could be taken from the web into the command-line interface. Bedrock users got a small change in 2.0.24 as well: Claude Code began displaying `awsAuthRefresh` output when authentication was required.